While reviewing a colleague's sandbox settings, a platform engineer notices something that looks like a bug: when an allow and a deny cover the same place, the allow wins for reading but the deny wins for writing. She asks whether one of them is backwards.

Neither is. Anthropic Sandbox Runtime (srt) makes the precedence opposite on purpose: `allowRead` overrides `denyRead`, while `denyWrite` overrides `allowWrite`. The two directions match the two defaults. Reads start open, so a user denies a wide area and carves a readable region out of it, as in `denyRead: ["/Users"], allowRead: ["."]`. Writes start closed, so a user allows an area and carves a protected region out of it by listing that region in `denyWrite`. In both cases the second list is the exception to the first.